# Questions from a Team Lead Planning a Claude Enterprise Department Session

**What is department-level enablement?**
It is a targeted training session for Claude Enterprise built around the workflows that one team really performs. An executive sponsor takes part to signal leadership support.

**What is my role as team lead?**
You partner with the rollout team to identify high-value use cases. The session also provides prompt templates that your team can use right away.

**Is one session enough?**
Schedule a follow-up 2–4 weeks later. Its purpose is to address the questions that arise once people have used Claude on real work.

**My team wants answers drawn from our own material. Which feature should I show?**
Show Enterprise Search. It links internal knowledge bases and documents to Claude so that the answers are specific to your organization, and it supports various file formats and integrations.

**We also have a specialized task that we repeat. What helps there?**
Skills fit that need. They are folders containing instructions, scripts and resources, and Claude loads them dynamically to perform better on specialized tasks.

**Where can I find ideas for use cases?**
Anthropic's Use Case Library holds curated examples of Claude applications across different business functions.

**Where should people study between the session and the follow-up?**
Three other self-service resources from Anthropic cover different ground. Claude Academy teaches Claude fundamentals, prompt engineering and advanced features through interactive courses. The Help Center has documentation and FAQs on Claude Enterprise. Anyone working with Claude Code or the API should go to the Docs Site.